Working with sound and added media in a recording calls for its own tools. On the audio side, Claude has `editing_apply_smart_mutes` and `editing_insert_audio`. Media is covered by `editing_insert_media_as_scene`, and stock content by `editing_get_stock_media`, `editing_get_stock_music` and `editing_insert_stock_media`. The six names come from the tool list of the Riverside connector in the Claude marketplace, which links Claude to Riverside, a platform for making videos and podcasts.